A game studio's agent keeps design notes in a memory store, and one revision of a note spoils the ending of the story. Noor, the studio's Go developer, is asked to black out that particular revision. She looks for a delete method on versions and finds none.

In the Anthropic Go SDK, the beta service `client.Beta.MemoryStores.MemoryVersions` has `Get`, `List` and `Redact`, and `Redact` is the one for her task. It redacts a memory version by calling POST `/v1/memory_stores/{memory_store_id}/memory_versions/{memory_version_id}/redact`.

```go
// params is an anthropic.BetaMemoryStoreMemoryVersionRedactParams
version, err := client.Beta.MemoryStores.MemoryVersions.Redact(ctx, memoryVersionID, params)
```

The positional string is the `memoryVersionID`, not the ID of the memory or of the store. The call returns `*anthropic.BetaManagedAgentsMemoryVersion`, the same type that `MemoryVersions.Get` returns.